**How an MCP client learns which authorization servers are trusted**

After a 401 from an HTTP-based server, a Model Context Protocol (MCP, version 2026-07-28) client needs to know where tokens for that server come from. The answer is a list that may never be empty, published beside the server's own URL and its supported scopes:

```json
{"resource": "https://your-server.com/mcp", "authorization_servers": ["https://auth.your-server.com"], "scopes_supported": ["mcp:tools"]}
```

That list is `authorization_servers`, and the file holding it is the server's Protected Resource Metadata document, defined by RFC 9728.